An agency developer writes a careful prompt for her helper agent, telling it to search, fetch pages and return short findings. She leaves the lead agent's prompt nearly empty, assuming that the lead can look up how its helpers work. In a Claude Managed Agents (beta API) multiagent team, it cannot. Nothing on the server shows the orchestrator (the planning agent) the prompts of the workers it delegates to, so the orchestrator knows only what it is told. The workers' behavior has to be described accurately in the orchestrator's own prompt: for her team, that they use web search and page fetch and report distilled findings. The economics of the orchestrator pattern, with a frontier model planning and cheap models reading, depend on that description matching what the workers really do.